**Does the compliance feed show new billing values?**

*Someone changed one of our billing details. I figured the activity record would show me what they set it to, but I can't find the value anywhere. Am I reading it wrong?*

You are reading it correctly. The `billing_detail_updated` activity in the Claude API's compliance feed (`GET /v1/compliance/activities`) records that one of the organization's billing details changed, and it does not include the value itself. It does report what the member did, in the `action` field:

- `set`: a value was set.
- `removed`: a value was removed.
- `proposal_accepted`: a change that Anthropic proposed was accepted.
- `proposal_declined`: a change that Anthropic proposed was declined.
- `unspecified`.

A separate property named `field` identifies which billing detail was affected.